An independent developer wrote a Claude plugin for planning vegetable gardens. Friends install it from a link he sends around, but he wants strangers to be able to discover it, whatever plan they're on.

The route for that is Anthropic's directory. A plugin he builds can be submitted there, and once it's published, people on Free, Pro, Max, Ultra, Team and Enterprise plans can find it and add it to their accounts. Submitting doesn't list it right away: Anthropic checks a plugin before it's listed, and every version in the directory gets automated validation and a security scan. People who install it from the directory then receive his new versions automatically after they sync.